There is a period when a new model capability or an experimental feature exists on Claude Platform but has not yet become part of the standard API. Developers can still use it during that period. Cloud sandboxes for Claude Managed Agents, currently in beta, are an example, and they require `managed-agents-2026-04-01`. The general mechanism that grants this early access is the beta header.